Saving an empty comment in a diff review playground removes that line's entry, while saving real text records it in `comments`, the object keyed by line identifier. The text is trimmed before the check:

```javascript
const comment = textarea.value.trim();

if (comment) {
  comments[lineId] = comment;
} else {
  delete comments[lineId];
}
```

Either way, `renderDiff()` runs next to update the comment indicator, followed by `updatePromptOutput()` to rebuild the prompt. This logic lives in `saveComment(lineId)`, part of the diff review template of the playground skill in the GitHub repository anthropics/claude-plugins-official.